# Decision guide: which limits to set on a Claude Agent SDK agent

An agent built with the Claude Agent SDK (Python or TypeScript) works in turns. In each turn Claude produces output, and the SDK runs any tools that the output requests. If you set no limits, turns continue until Claude finishes on its own. Two options let you stop the loop earlier: `max_turns` / `maxTurns` caps the number of turns, and `max_budget_usd` / `maxBudgetUsd` caps turns based on a spend threshold.

**The task is small and well scoped.** Running without limits is fine. A question such as "what files are here?" might need two or three turns: one or two that call the `Glob` tool, and one that reports the results.

**You can list the steps and want a fixed ceiling.** Use `max_turns` / `maxTurns`. Add up the turns that include tool calls, then add one for the closing text-only response. If you omit that last turn, the run ends with a `ResultMessage` of subtype `error_max_turns` and you get no final response.

**The task is complex.** A request such as "refactor the auth module and update the tests" can chain dozens of tool calls over many turns, because Claude adjusts after each result. A turn cap sized for a quick question would cut this work short.

**The prompt is open-ended.** Something like "improve this codebase" can run long when nothing limits it, so set a turn cap, a budget, or both.

**The agent runs in production.** Setting a budget with `max_budget_usd` / `maxBudgetUsd` is a good default.